A platform engineer at a game studio needs to switch off one Opus release in Claude Desktop on 3P (third-party), and he has begun listing every dated and provider-prefixed spelling of its ID. One entry in the `deniedModels` key, the array of disabled models (since version 20.10192.0), is enough, because entries match by these rules:

- `opus`, `sonnet`, `haiku`, or `fable` disables that whole family.
- `claude-opus-5-5` disables that version, with any date or provider prefix.
- `claude-opus-5` disables every 5.x version.
- Any other text matches only the model or deployment with exactly that name.

```json
{"deniedModels": ["claude-opus-5-5"]}
```

A deployment with a name of its own is also matched by its `behavesAs` value, the `inferenceModels` attribute naming the Claude model behind it. The key does not cover the Microsoft 365 add-in, Claude Code in a terminal, or sub-agents where an SSH host starts Claude Code through its own launcher.